Two Intuit documents apply when a user connects one particular tax plugin to Claude, and the wording differs for each. The user agrees to a Terms of Service document and acknowledges Intuit's Global Privacy Statement, both through the act of connecting. The plugin carrying this condition is Intuit TurboTax, and the terms in question are the Intuit TurboTax Terms of Service, linked from its Claude marketplace listing.